The finance lead at a tax-season bookkeeping app asks for a guaranteed token count per request. A developer proposes dialing Claude Opus 5.6 down and treating that setting as the spending cap.

The setting in question is the effort parameter, and it can't serve as that guarantee. Effort is a behavioral signal, not a strict token budget. At a lower level, Claude still thinks about problems that are difficult enough; it thinks less than it would at a higher level. A tangled reconciliation question can therefore still involve reasoning with `output_config.effort` set to `low`.

Effort remains the right tool for a related goal: governing how deeply Claude thinks. Wherever adaptive thinking is available, effort is the recommended control for thinking depth, and Claude Opus 5.6 has adaptive thinking always on.